Choosing which peaks to keep from scATAC-seq data can rest on accessibility, variance or location. By accessibility, the 50,000 most frequently accessible peaks are retained:

```python
peak_accessibility = np.array(adata.X.sum(axis=0)).flatten()
top_peaks = np.argsort(peak_accessibility)[-50000:]  # Top 50k peaks

adata = adata[:, top_peaks].copy()
```

By variance, scikit-learn's `VarianceThreshold(threshold=0.05)` retains the high-variance peaks, which are the most informative for clustering. By location, peaks in promoter regions or gene bodies are retained, provided that the peaks have been annotated. All three appear in `atac_peakvi.md`, the PeakVI reference of the scvi-tools skill in Anthropic's Bio-Research plugin, which notes that this choice is less established for ATAC than for RNA-seq.